An ecologist named Tom has field measurements from dozens of sampling sites and wants something he can explore rather than a static figure. Nothing in his data moves over time, so an animation isn't the point.

Claude Science in Claude covers this too. Animations are one of several things it can make on request: an interactive chart, a network, a 3D view, or a map are also available. After adding Claude Science, Tom attaches his measurements in a chat on a computer and asks for a map of the sites, then selects the result in Claude's answer to explore it beside the chat.

Each of these files contains the data it displays. Before Tom shares the chat, or shares only the map as a single result, he checks what the file holds.